**Tunnel URL fails from a Messages API request. Helm install of the MCP tunnel. Where are the logs?**

Two containers are worth reading. When the end-to-end check of a Claude Platform MCP tunnel (research preview) deployed with the Anthropic Helm chart doesn't succeed, pull the pod logs for both `mcp-proxy` and `cloudflared`, choosing each container with `-c`:

```bash
kubectl -n mcp-tunnel logs deploy/mcp-tunnel -c mcp-proxy
kubectl -n mcp-tunnel logs deploy/mcp-tunnel -c cloudflared
```

Both commands target the `mcp-tunnel` Deployment in the `mcp-tunnel` namespace, and only the container name differs. The same two logs are the place to look when the failure shows up in a Managed Agent session instead. After reading them, consult the MCP tunnels troubleshooting guide.